Long cached conversations are costly to resend after a refusal, because the second model has its own prompt cache and cache writes cost more than reads. Developers whose Microsoft Foundry offering is hosted on Azure can lower that cost through the Messages API with four models: Claude Sonnet 5.5 and Claude Sonnet 5.6 from the Sonnet family, and Claude Opus 5 and Claude Opus 5.5 from the Opus family. The feature is fallback credit, and it's in beta there.